**`hooks/hooks.json` in a Claude Code mod**

`hooks/hooks.json` is a required file in a mod, a Claude Code plugin whose entry point is a hooks module. Its `modules` key is an array with one path, which leads to the hooks module and is written relative to `hooks.json` itself. Settings hooks can live in the same file under a `hooks` key.

```json
{
  "modules": ["./register.js"]
}
```